Staying on an earlier SDK version for Amazon Bedrock `bedrock-runtime` means writing the end customer's `user_profile_id` into the request body yourself. Go offers `option.WithJSONSet()`, Java `.putAdditionalBodyProperty()`, PHP `extraBodyParams`, Rust `.extra_field()`, and Ruby `request_options: {extra_body: {...}}`. With `body` in TypeScript or `MessageCreateParams.FromRawUnchecked()` in C#, what you pass becomes the entire body, so repeat all the request's fields there. In Python, the option is `extra_body`:

```python
extra_body={"user_profile_id": "uprof_011CZkZCu8hGbp5mYRQgUmz9"}
```